Priya maintains an internal tools wiki and wants to link two things correctly: the place where Anthropic keeps its own packaged task instructions for Claude, and the place that explains the general format those packages follow. She had assumed one link would cover both.

She needs two. The GitHub repository anthropics/skills contains Anthropic's implementation of skills for Claude. Skills are folders of instructions, scripts and resources that Claude loads dynamically to improve performance on specialized tasks. A note at the top of the repository's README draws the line: for information about the Agent Skills standard, it sends readers to agentskills.io.

Priya therefore writes two wiki entries. "Anthropic's skills for Claude" points to anthropics/skills on GitHub, and "The Agent Skills standard" points to agentskills.io.